# Troubleshooting: Claude Desktop connects over SSH, but its programs won't install or run

**Symptom.** The SSH connection succeeds, and then Claude Desktop can't place or start the remote server (its SSH helper) or the engine on the host. The card can read `Couldn't install Claude Code on <host>` or `Couldn't copy Claude Code to <host>`, the two titles used for causes that have no card of their own.

**First step.** Select **View details** and match either the code in square brackets or the opening words of the message.

**`[SERVER_NOT_RUNNABLE]` or `[SETUP_DIR_NOEXEC]`.** The user sees `Ask <host>'s administrator to let Claude's server run`. The administrator has to make sure that the SSH user can run programs from `~/.claude/remote`. A home directory mounted `noexec` is one cause. Security software on the host can trigger `[SERVER_NOT_RUNNABLE]`, and a restricted login shell can trigger `[SETUP_DIR_NOEXEC]`.

**`[NO_INSTALL_RESULT]`.** The install step finished without printing a result. A `noexec` home directory is one cause here as well, so the mount options are worth checking for all three codes.

**`[CLI_NOT_RUNNABLE]`.** The message is `Claude Code didn't run on <host>`. One cause is an old C library: a glibc version below 2.17. Check it on the host:

```bash
ldd --version
```

A version of 2.17 or newer rules out that one cause only, since other causes are possible.

**`Unsupported remote platform`.** This entry is matched by its text. Use a host that has a supported operating system and processor.